**An external key refers to a key that already exists**

An external key, in the Claude Platform Admin API, is the registration of a customer-managed encryption key (CMEK) that the customer has already created in AWS KMS, Google Cloud KMS, or Azure Key Vault. Creating it points Claude Platform at that key. The call therefore needs the values copied during provider setup: a key ARN for AWS, a full key resource name for Google Cloud, or a vault URI, key name, and tenant ID for Azure.